**Hi! First week with the Claude API. When Claude opens a file in the code execution sandbox to read it, what shows up in my response?**

You'll see a call to the `text_editor_code_execution` sub-tool with the `view` command, for example `{"command": "view", "path": "config.json"}`. The content of the matching result block looks like this:

```json
{
  "type": "text_editor_code_execution_view_result",
  "file_type": "text",
  "content": "{\n  \"setting\": \"value\",\n  \"debug\": true\n}",
  "num_lines": 4,
  "start_line": 1,
  "total_lines": 4
}
```

`file_type` names the kind of file (`"text"` here), and `content` carries what the file contains. Three line fields come with it: `num_lines`, `start_line`, and `total_lines`. The API runs the operation server-side, so you read this block and don't send a `tool_result` back for it.